Printing Claude's text to the console as it arrives takes two checks per event in the Claude API C# SDK, because a stream also contains events that hold no text. Inside the loop, test whether the event is an incremental content update and whether that update is text, then write it out. Those tests are `streamEvent.TryPickContentBlockDelta` followed by `delta.Delta.TryPickText`.

```csharp
await foreach (RawMessageStreamEvent streamEvent in client.Messages.CreateStreaming(parameters))
{
    if (streamEvent.TryPickContentBlockDelta(out var delta) && delta.Delta.TryPickText(out var text))
    {
        Console.Write(text.Text);
    }
}
```